The lead-finder skill is part of Anthropic's Small Business plugin, which lives in the anthropics/knowledge-work-plugins repository on GitHub. Its output template fixes the sequence in which Claude hands over a prospect list. A summary in chat comes first, an XLSX spreadsheet comes second, and a write to the business owner's CRM (customer relationship management system) happens only after the owner approves it. The template's own wording is: "Chat summary first, XLSX second, CRM write only after approval."